**An idle event from a Managed Agents subagent lists an ID in `stop_reason.event_ids` that I haven't seen on the stream yet. Bug? And can I approve it anyway?**

It isn't a bug, and approving it right away is risky. On the primary stream of a Claude Managed Agents (beta) session, a subagent's `session.thread_status_idle` event can arrive ahead of the `agent.tool_use`, `agent.mcp_tool_use` or `agent.custom_tool_use` events that it lists. Sending `user.tool_confirmation` for a call whose event hasn't arrived can return a 400 error. Tie your answer to the call's own event instead: when it shows up on the primary stream with `evaluated_permission` set to `ask`, confirm it then.